**Tokens remain unrevoked after a tunnel is archived**

An archived Claude Enterprise MCP tunnel has its connections closed, yet its tokens have not been revoked. Unless the tunnel carried the banner "This is a beta tunnel," the compromise response has an Owner revoke them separately. The archived tunnel is opened from the **Tunnels** page in **Organization settings** after switching **Status** to **All**. Any revoke that fails is reported to the engineer. The tokens to revoke are all those listed under **Connect tokens** and under **Setup tokens**.